**Recovering when the only admin is gone**

Suppose an agency has exactly one person with tenant-level access to Claude for Government, and that person departs or loses account access. Adding administrators is normally self-service, done by someone already on the tenant administrator list. In this situation the path is different: getting a new tenant administrator appointed requires the agency to reach out to Anthropic.